**So I took over our cloud setup from a teammate, and refreshing the linked account in Anthropic's Verification Portal tells me some other profile manages our Claude Platform organization. What can I actually do about that?**

You have two options. The full message after clicking **Refresh** on the linked cloud account reads “The Claude Platform organization on this account is already managed under another Verification Portal profile”. When you see it, either sign in as an admin of that Claude Platform organization or contact Anthropic support at https://support.claude.com/en/articles/9015913-how-to-get-support.

The admin in question is an admin of the organization that the message refers to. If you go to support, include your organization's name, the cloud account's ID, and the exact message.